A trial consultant prepares background on the people in a lawsuit: who is on the bench, who will testify as an expert, who is suing, and who represents them. He asks whether Claude can be given tools for looking these people up in court records. The Trellis plugin, listed in the Claude marketplace for trial court litigators, has such tools in its Search group, whose names begin with `Search-`:

```
Search-search_judges
Search-get_judge_profile
Search-search_experts
Search-search_parties
Search-search_attorneys
```

Judges have two tools, a search and a profile lookup, while experts, parties and attorneys each have a search tool. The same group also contains `Search-get_specialties` and `Search-get_matter_types`. The Trellis listing names expert witness vetting among the plugin's uses, which is one of his regular assignments.